**Keeping a secret on my side without opening a public endpoint?**

*Our Claude Managed Agents sandboxes are self-hosted, and the agent must call an internal API. I'd rather not host a webhook for Anthropic to hit.*

You don't have to. Vault `environment_variable` credentials are not yet supported on self-hosted sandboxes, and a custom tool is the route whenever vault credentials don't fit. A custom tool is one that your application runs. The agent emits an `agent.custom_tool_use` event. If the call is allowed, your orchestrator, which already holds the credential, executes it and returns a `user.custom_tool_result` event over the same authenticated event stream. No public endpoint is exposed, and the sandbox never sees the secret.